To identify which company a due diligence checklist covers, one private-equity command in Anthropic's Claude for Financial Services repository (anthropics/financial-services) gives Claude two paths. A name passed with the command is to be used as given, and without one the user is to be asked about the target and the deal. The instruction reads:

```
If a company name is provided, use it. Otherwise ask the user for the target company and deal details.
```

The command is `dd-checklist`, and its argument hint is `[company name]`.